`server-side-fallback-2026-06-01` is a beta for Claude's server-side fallback, the feature that retries refusals on another model, and it does not accept `"default"` as the value of `fallbacks`. That pairing returns a 400 `invalid_request_error`:

```text
fallbacks: Input should be a valid array
```

There are two fixes. Send `server-side-fallback-2026-07-01` and keep `"default"`, or replace the string with a list of entries.